An operations lead at an exchange-trading desk moves funds between company wallets all day and finds unfamiliar labels in the list of costing problems. TRES Finance returns each financial issue (a problem detected during cost basis calculation) with a lowercase `type`, and the tres-cost-basis skill of the TRES Finance plugin for Claude Code describes several of them.

`result_was_rounded` means minor rounding occurred during calculation, and it is low severity. `ignored` means a sub-transaction was skipped, for example an internal transfer to the same account. `no_opposite_tx` flags an internal transfer that has no matching counterpart. `circular_internal_sbxs` signals a circular dependency in internal transfer matching. The last two concern how internal transfers are paired, so they bear directly on the wallet-to-wallet movements that the desk makes.